**We never set effort. What value are our requests getting?**

*Chatty question, sorry! Our Ruby app calls two Claude models, Opus 5 for one job and Sonnet 5.6 for another, and nobody ever touched the effort setting. I figured the Claude API has one global default. Does it?*

There isn't a single default; it depends on the model. The setting is `output_config.effort`, which controls thinking depth, and when it's left unset these values apply:

| Model | Default effort |
|---|---|
| Claude Opus 5.6 | `medium` |
| Claude Sonnet 5.6 | `medium` |
| Claude Opus 5.5 | `medium` |
| Claude Opus 5 | `high` |

So your Claude Opus 5 job runs at `high` and your Claude Sonnet 5.6 job runs at `medium`. To have both use the same level, set `output_config.effort` explicitly on the requests.